**I was told long-lived access to Claude on Bedrock means a long-term key. True?**

*A teammate said that anything needing lasting access has to hold a token that doesn't expire.*

Your teammate has missed the recommended option. For Claude in Amazon Bedrock, the most secure long-lived access comes from a Bedrock service role with AWS-managed keys. AWS recommends long-term bearer tokens only for exploration.

Setup is split between two people. An AWS administrator provisions the Bedrock service role and grants developers the `iam:PassRole` permission on that role's ARN. The developer then passes the role, and Bedrock assumes it on the developer's behalf when the API is called. The Amazon Bedrock documentation for `bedrock-mantle` explains how to associate the role with your requests.